Some cloud tools and requests fail when Claude runs them against a host covered by a cloud connection in Claude Tag's federated agent access; logging Docker in to Amazon ECR and running `gsutil` are two examples. Two modifications lie behind such failures: the `Authorization` header is swapped for the connection's own credential, and certain paths are rewritten. The component that makes both modifications, under current behavior that may change, is Agent Proxy.